**None of the partner drivers fit our setup. What's the starting point for connecting Claude to a browser we control with Playwright?**

You write a driver, the code that operates the browser on Claude's behalf. In the Python or TypeScript SDK, where the browser toolset is in beta, a driver is a subclass of `BetaAbstractBrowserToolset20260801`. Its members are the individual browser actions, such as `navigate` and `screenshot`, and you override just the ones your browser supports.

The SDK passes two things to each member: the call context and the member's input as a typed object. For `navigate`, that object is `BetaBrowserNavigateInput`:

```python
from anthropic.types.beta import BetaBrowserNavigateInput
```

TypeScript drivers get the input types from `@anthropic-ai/sdk/resources/beta`.